Reviewing drafts from her team's new copy generator, product manager Hanne spots a model number and an emissions figure that nobody at her company ever provided. The generator is built on the orchestrator-workers pattern from the Claude Cookbook's Python tutorial (December 19, 2024), in which an orchestrator LLM picks subtasks and worker LLMs write them.

The tutorial's sample run showed the same thing. Its input was a request for an eco-friendly water bottle description, a target audience and three key features. The workers added the name "EcoFlow Pro", the model number EF-750-INS, certifications such as ISO 14001, and carbon figures such as 2.8 kg CO₂e per unit. None of that was supplied product data; it was generated example copy. The tutorial's validation catches empty worker output and doesn't check facts, so Hanne should compare each such detail with her real product records before publishing.